Priyanka planned to write a switch statement that inspects every incoming message's method name, plus separate validation code, to catch approval requests from Claude Code in her TypeScript chat bridge.

She can do both jobs with one object. In a Claude Code channel (an MCP server that pushes events into a session, in research preview; Team and Enterprise organizations must enable it), permission relay requests are handled with a Zod schema. `setNotificationHandler` routes by the `z.literal` on the method field, so the schema is the validator and also the dispatch key:

```ts
import { z } from 'zod'

const PermissionRequestSchema = z.object({
  method: z.literal('notifications/claude/channel/permission_request'),
  params: z.object({
    request_id: z.string(),
    tool_name: z.string(),
    description: z.string(),
    input_preview: z.string(),
  }),
})

mcp.setNotificationHandler(PermissionRequestSchema, async ({ params }) => {
  // format the prompt and send it to the chat platform
})
```

Here `mcp` is her `Server` instance. It must declare `claude/channel/permission`, which she should do only if senders are authenticated.